The **Kubernetes** tile is the option to select in the Claude Console's **Connect workload** wizard when a cluster's pods will use Workload Identity Federation (WIF) with the Claude API. The wizard opens from the Workload identity page at `platform.claude.com/keys/workload-identity`. It registers the federation issuer, creates a service account and creates a federation rule for you. The values that describe the issuer and the rule do not depend on the route, so the same ones can be sent to the Admin API.